A genealogy site has a Ruby web app and a PHP import tool, and both log any refused sign-in as a generic crash. The developer wants a dedicated handler that records the status and, where available, a request ID.

Anthropic's SDKs report a failed Workload Identity Federation (WIF) exchange, the trade of an identity provider's JWT for a short-lived Claude API token, as `WorkloadIdentityError`. Some languages use their own type: `Anthropic::Credentials::WorkloadIdentityError` in Ruby, `error` in Go, `UnexpectedStatusCodeException` in Java, `WorkloadIdentityException` in C#, and `OAuthException` in PHP. Each carries the HTTP status and the error details from the response body. Except in C# and PHP, the SDK also gives the request ID, on the error, in the exception's response headers, or in the error's message. The Ruby app can log a request ID, and the PHP tool has only the status and details.